**`src/sessions.ts`, the sidebar's data source**

`src/sessions.ts` feeds the sidebar of the Chat SDK × Claude Managed Agents quickstart, a browser research analyst at `managed-agents/chat-sdk` in anthropics/claude-quickstarts. It has three operations: list, create and replay sessions. A session here is a persistent Managed Agents session, one per conversation, and the `useChat` conversation ID is the session ID. Transcripts replay from the session's event log, and the server itself stores nothing.